**A colleague who migrated last told me to audit how we read tool input before moving to Claude Opus 5.6. We're on Claude Opus 4.6. Is that step ours too?**

It isn't listed for you. In the Claude Opus 5.6 migration checklist for Messages API code, checking how your code reads tool input appears for just two starting models: Claude Opus 4.5 and Claude Opus 4.1. If your colleague's service ran on one of those, the advice was right for that service.

From Claude Opus 4.6 you still have other tool work. Replace forced tool use with `auto`, handle output that fails your schema if you use strict tools, and check your tool loop if you use both server and client tools.